**What stays the same when Claude's mobile design changes**

Chats, projects, and a user's plan all stay the same while the appearance of Claude's mobile apps changes, Anthropic says. The change in question is a refreshed look, and it is being released gradually rather than to everyone at once. The rollout starts on one app, which is Claude for iOS.